The date `2026-10-21` is the version value that a hand-written HTTP client sends when it manages plugins for a Claude Enterprise organization. It goes in the `anthropic-version` header, next to `x-api-key`. When the body is JSON, a third header joins them:

```http
x-api-key: <Enterprise Admin API key>
anthropic-version: 2026-10-21
content-type: application/json
```

These are the header requirements for raw calls to the Plugins API. Anthropic's SDKs and the `ant` CLI supply the version header automatically.